**`clock.sleep` inside a stub in Claude Code mod tests**

`await clock.sleep(2000)` is used inside a stub, a function passed to `on` that answers a call in Claude Code's place during a mod test. It holds back the stub's answer until the test has advanced the mock clock that far. This is the way to simulate a slow model or process with the `claude-code/testing` kit.

```typescript
const clock = mock.clock(on)
on('process.run', async ($, e) => {
  await clock.sleep(2000)
  return { value: { exitCode: 0, stdout: 'done', stderr: '' } }
})
```